Several differently worded versions of one passage, or a story whose content turns out differently between attempts, are signs of more creative and diverse generation. To get such results, a user encourages the language model to look beyond its most likely predictions toward rare, uncommon, or surprising words and sequences. The control for this is temperature, the parameter governing randomness in text generation, and higher values lead to the greater diversity.